**Our company manages its Claude setup in Anthropic's Enterprise Admin Console. I'm rolling Claude Code out to my team. Can people just log in and pick up our organization's configuration?**

Yes, from version 2.1.330 onward. That Claude Code release, dated November 20, 2026, added sign-in to organizations managed in Anthropic's Enterprise Admin Console. Each person signs in with:

```
claude auth login
```

After that login, Claude Code applies the organization's settings and uses the organization's cloud provider or gateway. Since the feature arrived in 2.1.330, have your teammates run `claude --version` to check which version they have installed before they try it.